**In the MCP enterprise flow, I thought the company's policy check happened once, while the user types their password. Is that where access gets decided?**

The policy step comes later than login. In SEP-990, the Model Context Protocol (MCP) proposal created on 2025-06-04, login leaves the MCP client holding a stored ID Token. The client then returns to the enterprise identity provider (IdP) and exchanges that ID Token for another token, called an ID-JAG. It's during this exchange that the IdP evaluates its policy, and it responds with the ID-JAG after that evaluation.

The ID-JAG is what the client later presents to the MCP authorization server. Since SEP-990 is Final and only records the accepted design, check the current MCP specification and its changelog for authoritative requirements.